**`docx-js.md` and `ooxml.md`: mandatory reading in the docx skill**

`docx-js.md` and `ooxml.md` are reference files that the docx skill in Anthropic's claude-agent-sdk-demos repository requires Claude to read from start to finish, never setting range limits. `docx-js.md`, about 500 lines, covers detailed syntax, critical formatting rules and best practices, and is read before creating a Word document. `ooxml.md`, about 600 lines, covers the API of the Document library, a Python library for OOXML manipulation, plus XML patterns, and is read before editing one.